**Returning a custom tool's output to a Managed Agents session from Go**

After your Go program has run a permitted custom tool for a Claude Managed Agents session, the output goes back as an event sent to that session. The event names the tool call being answered and includes the content. In the Go SDK's beta namespace, build an `anthropic.BetaManagedAgentsUserCustomToolResultEventParams`, set it as `OfUserCustomToolResult`, and call `client.Beta.Sessions.Events.Send` with the session ID.

```go
result := &anthropic.BetaManagedAgentsUserCustomToolResultEventParams{
    CustomToolUseID: "sevt_abc123", // the agent.custom_tool_use event
    Content: []anthropic.BetaManagedAgentsUserCustomToolResultEventParamsContentUnion{{
        OfText: &anthropic.BetaManagedAgentsTextBlockParam{Text: "Lint found no errors."},
    }},
}
_, err := client.Beta.Sessions.Events.Send(ctx, session.ID, anthropic.BetaSessionEventSendParams{
    Events: []anthropic.BetaManagedAgentsEventParamsUnion{{OfUserCustomToolResult: result}},
})
if err != nil {
    panic(err)
}
```